The preview events `event_start` and `event_delta` exist only on a live Claude Managed Agents (beta) stream. The first announces the type and `id` of an upcoming event, and the second carries incremental text for it. Neither is returned by `GET /v1/sessions/{session_id}/events`, which lists the session's event history, and neither appears in the event history of any session thread. A client that missed some deltas has no API call available to request them again.